**Marker placement decides the uncached input count in a Claude request**

Put the last cache marker on a system message holding a legal agreement, and the user's question that follows is counted as uncached input. Put the last marker on the final user message instead, as the four-breakpoint pattern does with tools, instructions, RAG documents and conversation history, and the count falls to near 0 for opening and later requests. The reason is that the Claude Messages API counts only tokens past the final `cache_control` breakpoint in this figure, which prompt caching usage reports as `input_tokens`.